**`prefix_mismatch_behavior` needs thinking on**

`prefix_mismatch_behavior` is invalid in a Claude API request that has thinking off. The setting, in beta under the header `thinking-binding-controls-2026-08-01`, sits in `thinking.block_binding` and chooses how to handle thinking blocks that fail the prefix check, the test that the content before a block is unchanged. Thinking counts as off when it's `"disabled"` or `"between_tools"`. Including the setting in either case returns a 400 error, and the rule holds on every model.